# How Zoom Phone granular scopes are built

The Zoom plugin, kept at `partner-built/zoom-plugin` in the GitHub repository anthropics/knowledge-work-plugins, is a Claude plugin for planning, building and debugging Zoom integrations. Its OAuth skill includes a reference file, `skills/oauth/references/granular-scopes.md`, that pairs Zoom API endpoints with granular OAuth scopes, the permission strings listed against each individual endpoint.

For the Zoom Phone groups SMS Campaign, SMS Consent, Setting Templates, Settings, Shared Line Appearance and Shared Line Group, every scope has the shape `phone:<action>:<resource>:<level>`. The action is read, write, update or delete, and each endpoint appears with both an `:admin` and a `:master` level.

Several resources split reading one item from listing many. "Get an SMS campaign" takes `phone:read:sms_campaign:admin` or `phone:read:sms_campaign:master`, whereas "List SMS campaigns" takes `phone:read:list_sms_campaigns:admin` or `phone:read:list_sms_campaigns:master`.

Setting templates show the same split. Adding one uses `phone:write:setting_template`, getting its details uses `phone:read:setting_template`, updating it uses `phone:update:setting_template`, and listing templates uses `phone:read:list_setting_templates`, each ending in `:admin` or `:master`.

Shared line groups use all four actions: `phone:write:shared_line_group` creates a group, `phone:read:shared_line_group` gets one, `phone:update:shared_line_group` changes it and `phone:delete:shared_line_group` removes it. Listing groups uses `phone:read:list_shared_line_groups`. All five carry either suffix.

One SMS Campaign endpoint adds a form with no level at all. "List user's opt statuses of phone numbers" is listed with the unsuffixed `phone:read:sms_campaign_number_opt_status` alongside its `:admin` and `:master` versions. No other SMS Campaign endpoint has an unsuffixed scope.